The checkpoint endpoint of the Access Transparency transparency log (beta, part of the Compliance API) supplies the latest checkpoint on your first verification run. A checkpoint is the signed statement that commits to every log entry so far through a Merkle tree hash. Later runs obtain it differently: each one requests a consistency proof from the tree size saved previously. That response contains both the proof and the latest checkpoint, so a single request establishes the checkpoint that the run goes on to check.